The Compliance API, which records an organization's activity, can't be turned off by you in a Claude Console organization that has Enterprise Frontier Safeguards (EFS), a beta feature available on Claude Models on Google Cloud (Anthropic managed). Its reach through the organization hierarchy is limited. If the Claude Console organization has a parent organization, the Compliance API doesn't spread to that parent or to the parent's other organizations.